The Code Modernization plugin's live progress pane, an early-access feature built on Claude Code's function hooks, has no refresh button. It draws what it shows from files, including those the plugin's commands write, and it reads them again by itself at three moments: after a command writes, when a turn ends, and every 20 seconds while idle.